A usage dashboard for an insurance-quote explainer shows a single token total per Claude request. The product manager wants a second column showing how much of Claude's output went to thinking, and the developer has been estimating it by subtracting a rough word count of the reply.

The Claude Messages API response already reports both numbers. Output tokens are in `response.usage.output_tokens`, and thinking tokens are one level deeper, in `response.usage.output_tokens_details.thinking_tokens`. In the Python SDK, where `response` is the result of `client.messages.create`:

```python
details = response.usage.output_tokens_details
thinking = details.thinking_tokens if details else 0
output = response.usage.output_tokens
```

The middle line is a guard: when the details object is missing, the code records 0 thinking tokens and avoids reading an attribute that isn't there. These are the same two values that Anthropic's example prints when comparing effort levels, the settings for how many tokens Claude spends on a response.